**Terraform apply for my EFS bucket failed halfway. Must I tear it all down?**

*Setting up customer-owned S3 storage for Enterprise Frontier Safeguards. Relatedly, what if the bucket already exists in my own account from a previous apply?*

No teardown is needed. For customer-owned storage in Enterprise Frontier Safeguards (EFS, in beta), a first Terraform apply that stops partway can be repeated: run the identical apply, and it creates whatever is still missing.

If an earlier apply left the bucket in your own AWS account, stay with the same bucket name. You then have two options, either restoring the Terraform folder's state or running `terraform import`.

A name held by a different AWS account is the exception, because rerunning the apply doesn't fix that failure.